# Test plan for a client that writes plugin installation settings

**Scope.** The client wraps `POST /v1/organizations/plugins/{plugin_id}/installation_settings/{target}` in the Plugins API, which is limited to Claude Enterprise organizations. An installation setting controls who can use an organization-owned plugin. Tests run with an Enterprise Admin API key that has `write:plugins`; group lookups need `read:rbac_groups`.

**Call under test (Python SDK).**

```python
client = anthropic.Anthropic()

setting = client.organization.plugins.installation_settings.update(
    "rbac_group_01F3xQqQzXyWvUtSrQpOnMlK",
    plugin_id="plugin_01Hq3vX8kZcN2mB7pR4tY9wL",
    installation_preference="available",
)
```

**Body.** `installation_preference` is mandatory and is the sole field. Cover all four values: `required`, `auto_install`, `available` and `not_available`.

| Case | Expected result |
| --- | --- |
| Target has no setting yet | The setting is created and returned. |
| Target holds a different value | The value changes and the setting is returned. |
| Target already holds this value | Nothing changes. |
| Plugin is member-owned | `404`; such plugins use shares. |
| Target is not `organization` and not an `rbac_group_` ID | `400`. |
| Group is not visible in `GET /v1/organizations/rbac_groups` | `404`. |

**Response shape.** Assert that the `plugin_installation_setting` object has `plugin_id`, `target`, `installation_preference`, `created_at` and `updated_at`. Expect no `id`, because the pair `(plugin_id, target)` addresses a setting. Expect no actor either; that appears on the `plugin_installation_preference_updated` event in the Activity Feed. After a change, the plugin's own `updated_at` should match its earlier value.

**Concurrency.** Verify that the client finishes one write for a plugin before it starts the next. The server processes simultaneous writes to one plugin in turn and can answer some with `503` and `x-should-retry: true` without applying them. Simulate that response and check that the client pauses a second or two, then repeats the write.